**Comparison: three kinds of comment in the Ordinal connector for Claude**

Ordinal is a social media platform for B2B teams, and its connector lets Claude act in an Ordinal workspace. The word "comment" turns up in three of the connector's capabilities, each time with a different meaning.

| Kind | What Claude can do | Related tools |
|---|---|---|
| Team comments | Leave comments for the team, alongside requesting and tracking approvals | `ordinal_manage_comments`, `ordinal_manage_approvals`, `ordinal_list_approvals` |
| Scheduled comments | Schedule comments, likes and reposts from teammates' profiles for when a post goes live | `ordinal_manage_engagements`, `ordinal_list_engagements` |
| LinkedIn comments | Triage comments and @mentions, then reply or react from connected accounts | `ordinal_list_linkedin_monitoring_comments`, `ordinal_list_linkedin_monitoring_mentions` |

The first kind is addressed to colleagues and is grouped with the approval process. The second belongs to what Ordinal's listing calls team engagement: the activity comes from teammates' profiles and is tied to the moment of publication. The third concerns comments on LinkedIn itself, and it carries a stated condition, since LinkedIn comment and mention monitoring is available only on workspaces where it is enabled.

Analytics is a separate capability from all three. A user who wants numbers asks Claude to pull analytics, which cover post performance, follower growth and LinkedIn account trends. The connector lists `ordinal_get_analytics` among its tools.